**Q: Which beta header goes with spend reports by project tag, and does every org type get them?**

The header is `analytics-usage-cost-2026-08-24`. Breaking down usage and cost by claude.ai project and by project tag (a label such as `cost_code` = `CC-4410` that your organization puts on a project) is a beta capability of the Usage and Cost Analytics API.

Not every organization can use it: these reports are only for Claude Enterprise organizations. A Claude Console organization still uses the Usage and Cost Analytics API to split up cost, but the dimension to use there is the workspace rather than the project or project tag.